**`permissions.allow`, the default permission mode, `agent`, and `skillOverrides`**

`permissions.allow` (Claude Code's allow rules), the default permission mode, `agent`, and `skillOverrides` can't be set from the Enterprise Admin Console. An organization that needs any of them keeps managed settings on the computer beside the console. The values on the computer then stay in force after the developer signs in to the organization from Claude Code. This behavior requires Claude Code 2.1.337 or later.